**The single-layer shadow available to MCP Apps in Claude**

Among the drop shadows that Claude's host client supplies to an MCP App (an interactive interface inside the conversation), only one consists of a single layer. Its value is `0 1px 2px 0 rgba(0, 0, 0, 0.05)`, and its 0.05 alpha is half the 0.1 alpha used by the three two-layer shadows. The style variable that carries this value is `shadow-hairline`.